Encryption, versioning, access logs, access control and locking: a storage location needs all five before it holds Terraform state for `anthropics/anthropic`, Anthropic's Terraform provider. The location should be a remote backend, and nothing apart from the applying pipeline should be able to read it. Setups that fit this description include HCP Terraform, GCS with a customer-managed key, and S3 with least-privilege IAM plus a KMS key.